**We have our own qualification framework and deal stages. Can the Claude Sales plugin work with those, and what does it come with?**

Yes. The Claude Sales plugin ships with ready-made skills for six jobs: account research, call prep, call summaries, competitive intelligence, pipeline review and forecasting. Anthropic describes these skills as configurable to a team's methodology, stages and templates. The ready-made skills are a starting point, and a team can add its own playbooks, plays and qualification framework to them.